The same event can reach a reconnecting Claude Managed Agents client (beta) by two routes, because the new stream is already open when the history is fetched. A C# client deals with the overlap in a fixed order. It first answers the calls that the history shows as waiting. It then moves to the new stream and passes over anything it has dealt with before. The key for that comparison is the event ID.